# Staged rollout: earning trust in memory deletions

A team moving Claude Managed Agents (beta) sessions to self-hosted sandboxes wants evidence before its Python workers delete anything from a memory store. The `memory_sync_deletions` option allows a gradual approach, and no setting of it affects uploads or downloads.

**Stage 1: observe.** Start in `"log_only"`, a dry run that performs the enabled mode's checks and merely logs each memory it would have deleted. Create `/workspace` first. Inside an async `main()`, with `asyncio`, `contextlib` and `signal` imported, `AsyncAnthropic` taken from `anthropic` and `EnvironmentWorker` from `anthropic.lib.environments`:

```python
async with AsyncAnthropic(auth_token=environment_key) as client:
    worker = EnvironmentWorker(
        client,
        environment_id=environment_id,
        environment_key=environment_key,
        workdir="/workspace",
        memory_sync_interval=10,
        memory_sync_deletions="log_only",
    )
    task = asyncio.create_task(worker.run())
    loop = asyncio.get_running_loop()
    for signum in (signal.SIGINT, signal.SIGTERM):
        loop.add_signal_handler(signum, task.cancel)
    with contextlib.suppress(asyncio.CancelledError):
        await task
```

This worker syncs no more often than every 10 seconds and cancels its task on `SIGINT` or `SIGTERM`.

**Stage 2: compare.** Read the logged deletions beside the session's event stream, where the agent's memory reads and writes show up as regular tool events. The Claude Console lets you view and edit memories, and memory versions and redaction work, exactly as for cloud sessions.

**Stage 3: choose.** If the log matches what the team expects, switch to `"enabled"`, the default. A memory then leaves the store once a later sync confirms that its local file is still absent. If local deletions should never propagate, use `"disabled"`. Go workers spell the values `environments.MemorySyncDeletionsLogOnly`, `environments.MemorySyncDeletionsEnabled` and `environments.MemorySyncDeletionsDisabled`.